A procurement analyst keeps supplier quotes in a folder and has been attaching them one at a time whenever she asks Claude to compare prices. Her company runs Claude Desktop as a third-party (3P) deployment, and she added the quotes folder to her project weeks ago, yet Chat doesn't read it.

Claude Desktop v2.19675.1, released 2026-10-05, added read-only access in Chat to project folders for third-party deployments. The access covers folders added to a project after that update, and hers was added earlier. Two steps fix it: she adds the folder to the project again, and then she starts a new chat. In that new chat Claude can read the quotes. Because the access is read-only, Chat can use the files but can't change them.